A `PostToolUse` hook on the Agent tool that expects a finished report gets only the start of the work in unscheduled Claude Desktop tasks, as of v20.24353.0 (2027-01-05) in third-party (3P) deployments. In those tasks the delegated work runs in the background while Claude keeps replying to messages, and it begins only at a user's request. Scheduled tasks were left out of this change to subagents.